An operations engineer is deploying a service that receives Zoom notices. She needs to know which setting to place on the host, and what a caller sees when its request fails the check, so she can recognize it in the logs.

In the example handler from the partner-built Zoom plugin's authentication guide, part of Anthropic's knowledge-work-plugins repository, the route is `POST /webhooks/zoom`. The webhook secret comes from the `ZOOM_WEBHOOK_SECRET` environment variable. When signature verification fails, the handler answers with HTTP 401 and the text "Invalid signature", and it returns before the event body is processed.

```javascript
app.post('/webhooks/zoom', (req, res) => {
  if (!verifyWebhook(req, process.env.ZOOM_WEBHOOK_SECRET)) {
    return res.status(401).send('Invalid signature');
  }
  
  // Process webhook
  const event = req.body;
  // ...
});
```

`verifyWebhook` computes the expected signature with that secret, so the engineer sets the variable on the host before the service starts.